Daniel administers a platform team's alerting. A service that retrieves tool-generated files from the Claude API labels every HTTP 400 as "this file can't be downloaded", and he suspects that the label is sometimes wrong.

He is right. The Claude API's Download File endpoint, `GET /v1/files/{file_id}/content`, uses status 400 for `file_not_downloadable`, which means the file has `downloadable: false`, but four other codes share that status:

- `claude_code_key_creator_not_member`
- `cmek_key_disabled`
- `cmek_key_network_blocked`
- `organization_on_hold`

Each code appears as the value of `error.details.error_code` in the response body. Daniel has the service read that field and put the exact code in the alert, so that only `file_not_downloadable` produces the old message. The service also keeps a default case, because the endpoint can return the Claude API's general HTTP errors too.